**I assumed Claude Tag passes `scope` as a form parameter to the token endpoint. Is that right?**

*That's how my old OAuth client worked, so I planned to rely on it for read-only access.*

It isn't. With an `oauth2_jwt_bearer` credential in the Claude Tag API (beta, Claude Enterprise organizations only), the optional `scope` field travels in one place: the `scope` claim inside the JSON Web Token (JWT) that Claude Tag signs and exchanges for an access token. Whether it takes effect depends on the service reading it from the JWT. A service that doesn't look there can issue an access token with more access than you requested, or with less. Confirm how your service handles that claim before you count on it to make access read-only.